Priya, a sales operations lead, wants her team's account changes waiting for her every Monday morning. She assumes each run will pick up where the previous one stopped.

That assumption doesn't hold. The watchlist skill in the Common Room plugin suits a scheduled run, for example every Monday morning, but nothing records when the last run happened. Its window is the last 7 days unless the seller gives a start date, and Claude states the window in the heading:

```
## Watchlist — [window]
```

Because no last-run date is stored, the scheduled task's prompt should name its own window, matching how often the task runs. For Priya's weekly task, "since last Monday" or "the last 7 days" fits. A task on a different schedule needs a window that matches that schedule.